**A failing script and an empty result**

Say Claude requests a script that fails and writes its error message only to stderr, the standard error stream. An application that forwards just stdout would hand back nothing about the failure. The application should combine stdout and stderr and place both in the `tool_result` block it returns through the Claude API. That is the expected content of a result for the bash tool (`bash_20250124`), the client tool whose commands the application executes in its own shell session.